**Code review: the second request in a Claude client tool exchange**

This Python SDK change follows a first Messages API request that defined a `get_weather` tool in `tools`, sent the user's question in `messages`, and stored Claude's reply in `response`. Because `get_weather` is a client tool, the application runs it. The author then appended only this:

```python
messages += [{"role": "user", "content": weather}]
```

**Reviewer:** Two things are missing. Claude's previous response belongs in the conversation as an assistant message, and the weather should travel in a `tool_result` block that points to the call it answers. The `tool_use` block gives you what you need: `id` identifies the call, `name` tells you which tool to run, and `input` holds the arguments. Suggested version:

```python
tool_use = next(block for block in response.content if block.type == "tool_use")
weather = "15 degrees Celsius, partly cloudy"  # your lookup goes here

messages += [
    {"role": "assistant", "content": response.content},
    {
        "role": "user",
        "content": [
            {"type": "tool_result", "tool_use_id": tool_use.id, "content": weather}
        ],
    },
]
followup = client.messages.create(
    model="claude-opus-5-6",
    max_tokens=1024,
    tools=tools,
    tool_choice={"type": "auto", "disable_parallel_tool_use": True},
    messages=messages,
)
final_text = next(block for block in followup.content if block.type == "text")
print(final_text.text)
```

The follow-up passes the same `tools` list again, and the final answer is read from a `text` block.

The `next(...)` expression takes just one `tool_use` block, while Claude can place several in a response. Put the `tool_choice` setting shown here on the first request too, since it asks for at most one tool call in each turn. If this code feels like too much to maintain, the SDK's tool runner executes your tools and sends the results back for you.